Sharing a Claude artifact gives the people you share with the artifact itself and the comments left on it. Your conversation with Claude, in which you described and shaped the artifact, is not part of what they see. An artifact opens beside a conversation but has its own link, and that link is what teammates use.